`-32001 Access token is required` is a Zoom MCP error covered in the quick fixes of the zoom-mcp runbook, part of the partner-built Zoom plugin for Claude. The runbook gives the likely cause as a token environment variable that is missing or empty. Its fix has two steps: export `ZOOM_MCP_ACCESS_TOKEN`, then restart Claude Code.

```bash
export ZOOM_MCP_ACCESS_TOKEN="your_zoom_user_oauth_access_token"
```